A freelance developer finishes an afternoon of skill tests and only then goes looking for how many tokens each run consumed and how long it lasted. He never wrote the numbers down, and he cannot find them in any file.

The schemas reference of the skill-creator skill, in Anthropic's claude-plugins-official repository, warns about this case. When a subagent task completes, the task notification includes `total_tokens` and `duration_ms`. The reference says of these values: "Save these immediately — they are not persisted anywhere else and cannot be recovered after the fact."

His missed figures are therefore gone. On the next round he copies both values, as each notification arrives, into `timing.json`, the wall clock timing file at `<run-dir>/timing.json`. The reference's example holds them like this:

```json
{
  "total_tokens": 84852,
  "duration_ms": 23332
}
```